Integration tests for a concert-ticketing backend in Go must run against a test project, but the shared build machine exports the production values. The developer's workaround rewrites the environment before each test and restores it afterward.

The backend uses the beta Go client for Claude Models on Google Cloud (Anthropic managed), the Anthropic-operated Claude API reached through a Google Cloud project. A value passed at construction beats environment variables such as `ANTHROPIC_GOOGLE_CLOUD_PROJECT` and `ANTHROPIC_GOOGLE_CLOUD_WORKSPACE_ID`, so the workaround can go:

```go
client, err := googlecloud.NewClient(ctx, googlecloud.ClientConfig{
    Project:     "tickets-test",
    WorkspaceID: "wrkspc_...",
})
```

The spelling depends on the SDK language. Go's fields are `Project` and `WorkspaceID`. Python and Ruby take `project` and `workspace_id`, while TypeScript and PHP take `project` and `workspaceId`.